Handling an end customer's erasure request on Claude Platform can take more than one call. Files and message batch results are stored in workspaces, and removing the customer's user profile leaves those workspaces and their contents in place. Anthropic also retains its trust and safety records about the profile's ID. What does go away is the profile and the details you provided for it, including `metadata`, `name`, and `external_user_details`. That removal is the job of `DELETE /v1/user_profiles/{id}`.